`sts:GetWebIdentityToken` and `sts:TagGetWebIdentityToken` are two AWS STS actions that every principal calling Claude Platform on AWS must be permitted to use, with SigV4 or with an API key. The platform's gateway calls STS as that principal to obtain a JWT, then forwards the JWT to Anthropic. Without either permission, requests fail with a 403 `permission_error` whose message names the denied action. Granting the `aws-external-anthropic` actions does not prevent this failure.